**How to move an existing Owner onto a custom role in Claude Enterprise**

This procedure uses Owner access, a Claude Enterprise setting in beta as of its announcement on October 20, 2026. It gives the people covered by a custom role full admin access while the rest of the role's limits still apply to them.

1. Go to Organization settings > Roles and open the custom role you want the person to hold.
2. On the role's Permissions tab, turn on Owner access. People in the role's groups now get full admin access under the role's remaining limits.
3. Add the Owner to a group that belongs to the role.
4. Change the person's role to Custom.

The order of the last two steps follows Anthropic's advice. Owner access takes effect only for members whose role is set to Custom, and Anthropic says to put an Owner in the group before changing their role.

One check is worth making alongside this work. Anyone who manages Identity & Access is able to switch on Owner access, and that includes switching it on for their own role. Anthropic recommends keeping the Identity & Access permission to people you trust with it, so review who currently holds it.